**Review comments: a batch script that an agent runs inside its sandbox**

The script below is meant for an agent in self-hosted Claude Managed Agents on Kubernetes, during a turn that may last several hours. The helper scripts belong to the project.

```bash
./watch-logs.sh &
./export.sh > /tmp/export.csv
./transform.sh /tmp/export.csv >> /workspace/totals.csv
git push
```

The comments assume the 1-hour limit: on Kubernetes and Docker Compose the sandbox that runs an agent's commands stops after about 1 hour, and the turn moves to a new one.

**Line 1.** The new sandbox will not restart this background watcher, so later steps must not rely on it.

**Line 2.** Anything in `/tmp` disappears at the switch. Write the export to `/workspace`, which carries over.

**Line 3.** An interrupted tool call runs again from the start, and `/workspace` keeps the files the first attempt left. With `>>`, the second run appends to the partial output and duplicates rows. Overwrite with `>` so a repeat does no harm. If your client approves this call, an interruption produces an error instead of a rerun, so plan for that result too.

**Line 4.** One push at the end is too late for a long turn. Have the agent push or upload after each stage.

**Outside the script.** The pull request also deletes the session as soon as the job finishes. Unsaved changes to memory stores are lost at a sandbox switch, and they are also lost on deletion. Archive the session before deleting it so that the sandbox has time to save them.